**Burning through the plan faster than expected**

Sam freelances on a Max plan and notices his Claude Code usage climbing. He wants concrete suggestions for lowering it, ideally with some applied for him.

On a Pro, Max, Ultra, Team or Enterprise plan, the `/doctor` setup checkup includes a usage check. It covers the changes that the `/usage` command recommends to lower plan usage, measured over the last 7 days. Claude proposes the changes it can make itself and reports the rest as advice, such as a command for Sam to run.

Two conditions apply. The usage check requires Claude Code v2.1.305 or later, and `/doctor` leaves it out while Remote Control is connected. If the usage findings are missing, Sam should check his version and whether Remote Control is connected.